**The no-connection time limit is not a security boundary**

The no-connection time limit on a Claude Desktop SSH host stops the remote server and its Claude Code engines after a period with no connection from Claude Desktop. It isn't a security boundary, because a program that runs under the SSH user's account can outlast it. To bound how long the credential on the host is useful, choose a credential that expires.